At a phone repair counter, a diagnostics bot is configured so that Claude must pick some tool on each turn. Since the battery stress test began running in the background, the logs sometimes show Claude pausing where the developer expected a parts lookup.

The bot uses async tools on the Claude Messages API, which require the wait tool in `tools`. Claude calls that tool when it has nothing else to do until a result arrives. It counts as one of the request's tools, so forced tool use can select it. A `tool_choice` of `any` may pick the wait tool, and a `tool_choice` of `tool` can name it.

The bot should therefore be ready to answer a wait call on a forced turn, or name the parts lookup with `tool` when that call is needed. Forcing applies only where the model and the thinking setting allow it.